**How does the Claude API match a delayed output to the right async tool call? By the job ID I put in the content?**

The match comes from `tool_use_id`. Save the ID of the call that you answered with `"status": "running"`. When the output is ready, add a `tool_result` block with that same `tool_use_id` to your next `user` message. This block is called a late result:

```json
{
  "type": "tool_result",
  "tool_use_id": "toolu_01",
  "content": "Job 12: 227 passed, 1 failed: test_login"
}
```

The example has no `status` because it's the call's final result, and a final result doesn't need one. Repeating the job ID in `content` is still useful when several calls run at once, since it can help Claude tell which call the output belongs to.